Auditing a populated three-statement model covers eleven areas, numbered 1 through 9 with two extra groups, 6b for equity financing and 6c for the net operating loss (NOL) schedule, placed after the debt schedule. The remaining areas are currency consistency, balance sheet integrity, cash flow integrity, retained earnings, working capital, scenario hierarchy, formula integrity and credit metric thresholds. Anthropic's 3-statement-model skill, which belongs to the model-builder agent plugin, gives Claude this set of check categories.